When a multiagent session in Claude Managed Agents (beta) has several threads, it helps to see their activity laid out across time, one lane per thread. The Claude Console's session viewer offers that view, lets you zoom it, switches to a thread when you pick its lane, and takes you to an event when you pick its mark. The component is called the timeline minimap.